**How to Place Claude Science in a Lab's Computing Setup**

Claude Science, Anthropic's agentic research app, is a standalone application for macOS and Linux. It runs a local daemon (a background process) and shows its UI in the browser. The model is the same as a Jupyter notebook, except that the agent is driving.

**Step 1: Install it where the data lives.** The host can be a laptop, a lab Linux box, a login node of a high-performance computing (HPC) system, or a cloud VM. Data, compute environments, and agents stay on that machine.

**Step 2: Open the interface.** The UI is in a browser. If the daemon is running on a remote machine, connect to it from your laptop browser over an SSH tunnel.

**Step 3: Point agents at your material.** Any local folder works, including FASTQ files, AnnData objects, and Seurat objects. Agents also connect natively to S3, GCS, GitHub, and institutional literature access.

**Step 4: Work across sessions.** Conda and pip environments are managed per specialist. Sessions, kernels, and artifacts persist across reboots.

**Step 5: Send large jobs to bigger hardware.** From the same session, Claude Science dispatches a demanding job to one of the lab's own resources:

- a GPU box
- an SSH host
- a SLURM cluster
- a serverless GPU account

For SLURM, a cluster job scheduler, the app auto-detects it and writes the batch directives.